**Why a routing's revision is not stripped to force a join**

Removing the revision from a routing so that it matches would price a new revision using the operations of the old one. No automatic fix is therefore offered when a routing's revision differs from the revision being quoted or held as current; the finding is called a *routing revision mismatch* and falls in class 4. A related finding, *routing with no matching part*, applies when the item master lacks the part altogether, and it is a class 1 orphan. Both labels come from `data-consolidate`, a Claude for Manufacturing plugin skill.